`digest-writer` is the write-holding worker in Reg Monitor, the Claude Managed Agent template for regulatory monitoring in Anthropic's claude-for-legal repository. Its tools are `Read`, `Write` and `Edit`. It has no connectors and does not touch untrusted documents such as raw feed content. The worker produces the digest file at `./out/reg-digest-<YYYY-MM-DD>.md` and emits a `handoff_request` so that the digest can be delivered to Slack.